**Claude Opus 4.8 as a platform default in Claude Code**

Claude Opus 4.8 became the default model for Claude Code on three platforms in version 2.1.207, dated July 11, 2026. The platforms covered by the change were Bedrock, Vertex and Claude Platform on AWS. Running `claude --version` shows the installed version, which tells you whether your copy is 2.1.207 or later.